**Decision guide: which Claude feature fits the task**

People using the Claude app on an Enterprise plan can choose among several features that add context or depth to a conversation. Match the need to the feature.

**The answer depends on current information.** Use web search, which looks things up in real time to supplement what Claude already knows.

**The goal is a full report on a topic.** Use Research, the deep research mode. It searches the web and synthesizes its findings into a comprehensive report.

**The problem is complex and needs careful working out.** Use extended thinking, which provides step-by-step reasoning.

**The work continues over many conversations and relies on the same documents.** Create a project. A project is a persistent workspace that groups conversations, holds uploaded reference files and carries custom instructions. With RAG for projects (retrieval-augmented generation), Claude searches those uploaded files so that its responses are grounded and accurate.

**Something useful came up in an earlier conversation.** Chat search finds past conversations, and memory lets Claude remember key details from one session to the next.

**The same specialized procedure comes up repeatedly.** Use a Skill, a reusable instruction set that teaches Claude a specialized workflow or domain expertise. A custom Skill can be built by talking it through in natural conversation or by configuring it manually. When several teams need it, the organization can deploy it across those teams and manage it in the organizational skills catalog.

For questions about a team's own documents, a project is the closer fit, because web search and Research draw on the web and RAG for projects draws on the uploaded files.